**As I understand it, dreaming in Claude Managed Agents does more than tidy up memory and can spot things that only show up across many sessions. Correct?**

That's correct. Dreaming, the research preview feature that reviews a Managed Agent's past sessions alongside its memory store, surfaces patterns that a single session can't see. Anthropic's May 6, 2026 changelog entry gives two examples: recurring mistakes, and preferences shared across a team. A mistake only looks recurring once several sessions are considered together, which is the view dreaming has. This pattern finding comes in addition to the cleanup work, in which duplicate memory entries are merged and stale ones are replaced.